**"Accepted" does not mean finished**

Orders on Sofia's print-shop MCP server are being marked paid before customers have entered anything on the checkout page. Her code flips the status the moment the customer clicks OK on the prompt to open the link.

The bug is a misreading of URL mode elicitation, the Model Context Protocol feature (specification 2026-07-28) that directs users to an external URL. The client's result in that mode looks like this:

```json
{
  "action": "accept"
}
```

It indicates only that the user consented to the interaction. It does not mean the interaction is complete. The checkout happens out of band, outside the MCP client, and the client is not directly informed of the outcome.

Sofia's server has to determine for itself whether payment finished, using the echoed `requestState` value or its own stored state, when the client retries the original request. URL mode may change in future revisions.